# Worked example: briefing Claude Opus 4.8 on a build-monitoring dashboard

A platform team wants a web dashboard that shows build status. Their first prompt to Claude Opus 4.8 lists the data and ends with "make it clean and minimal."

**The risk in that prompt.** Claude Opus 4.8's default look, with cream backgrounds and serif display type, suits editorial, hospitality, and portfolio briefs. It fits poorly on dashboards and dev tools, and likewise on fintech, healthcare, or enterprise apps. This project is both a dashboard and a dev tool. The closing phrase is unlikely to solve that, because the default is persistent and generic wording such as "make it clean and minimal" or "don't use cream" tends to swap in another fixed palette.

**Choosing an approach.** The two reliable routes are specifying a concrete alternative and asking the model to propose options before building. This team already knows the look it wants, so it writes a spec. Claude Opus 4.8 follows explicit specs precisely.

**The second prompt.**

```text
Design a desktop dashboard for monitoring builds.

Visual direction: cold monochrome, pale silver-gray deepening into blue-gray and near-black. No bright accent colors.

Layout: a status summary, then a grid of pipeline cards, then a table of recent failures.

Use 4px corner radius consistently across cards, buttons, and inputs.

Typography: a square, angular sans-serif with wider letter spacing than usual in headings and navigation.

Buttons: flat, with subtle hover changes using transition: all 160ms ease out.

Keep the color palette within:
#E9ECEC, #C9D2D4, #8C9A9E, #44545B, #11171B.
```

**What changed.** The brief now states the visual direction, the order of sections, the corner radius, the typography, the hover transition, and an exact hex palette. Each of those is a decision that the first prompt left to the model's default.